During code review for a translation-memory service, a reviewer notices that the token endpoint lets each incoming JWT choose its own algorithm. The endpoint receives workload authorization grants from Claude Managed Agents, short-lived JWTs identifying an agent and its organization (beta, available by request). A decoded header looks like this:

```json
{
  "alg": "ES256",
  "typ": "oauth-wag+jwt",
  "kid": "key-..."
}
```

Correct verification starts with `kid`, which identifies the issuer's key to use for the signature. The `alg` in the grant must then equal the `alg` of that key, which is currently `ES256`. Two cases are always refused: `none` and any HMAC algorithm.

The reviewer asks for a comparison against the key's own `alg`, so a grant declaring anything else is rejected before a token is issued.